**Q: When I summarize my agent's history to free up context, I figured paraphrasing the user's request is fine since it saves tokens. Does Anthropic's example do that?**

No. `COMPACT_PROMPT`, the example summarization prompt in Anthropic's May 2026 guide to computer and browser use (written for Claude Opus 4.6, Sonnet 4.6, Haiku 4.5 and Opus 4.7), says:

```
CRITICAL: Preserve ALL user instructions verbatim. User instructions are the most
critical element. If they are lost, the agent will deviate from the task.
```

The summary must carry every "DO NOT", "ALWAYS" and "MUST" instruction, plus any corrections or feedback that changed the approach. Before summarizing, the model is told to extract every instruction, requirement and constraint, identify whether the task is a repeatable workflow, and trace the actions chronologically.